# Worked example: raising a retry limit with Claude Code's Code Mode

Code Mode is an experimental, off-by-default Claude Code feature in which Claude writes JavaScript that makes tool calls, and Claude Code runs it. This example assumes a session with Code Mode on and a supported model: Claude Opus 5.5, Sonnet 5.5, Haiku 5.5, Fable 5.2, or later.

**The prompt.** You ask in ordinary language for a higher retry limit. You don't write any JavaScript yourself.

**The code.** Claude might produce this:

```javascript
const files = await $`rg -l "function retryPolicy" src`.text();
const target = files.trim().split("\n")[0];
await edit(target, "maxAttempts: 3", "maxAttempts: 5");
({ edited: target, tests: $`npm test -- retryPolicy`.nothrow() });
```

The first two lines find the file. The third line edits it, replacing `maxAttempts: 3` with `maxAttempts: 5`. The last line runs the tests and returns the file's path and the test output to Claude. The search result feeds directly into the edit, and Claude gets back only the two values it needs. Code for another task could also run commands in parallel.

**The wait.** Unless code can run in the background, you wait until it finishes, and it stops after ten minutes. That limit matters here if the test run is slow.

**What appears on screen.** The conversation shows the tool calls, such as the diff for the edit, and not the JavaScript. To read the code, press `Ctrl+O`, which opens the transcript viewer. Each piece of code is listed there as a collapsed **Code** row, along with a hint for expanding it.